The usage dashboard for a podcast-summary service shows suspiciously high token totals. Its query adds up the token numbers on every step of every Claude API trace.

That query overcounts, because one request's tokens can appear on several of its OpenTelemetry spans, the individual steps in a trace. Counting each token once means summing `gen_ai.usage.input_tokens` and `gen_ai.usage.output_tokens` on specific spans only. Among the spans that the Claude API emits, the ones to include are:

- `anthropic.model_request`
- `anthropic.compaction`
- `anthropic.session.outcome_evaluation`

The developer adds a filter on these three span names, which leaves out others such as the `anthropic.messages.create` server span. Spans from the Anthropic SDK follow a separate rule: `anthropic.messages.create` spans of kind `CLIENT` count only for requests that have no API spans.